Claude Platform on AWS is one of two platforms where Compliance API requests use the platform's credentials instead of an API key; the other is Claude Models on Google Cloud (Anthropic managed). On either one, a 404 `not_found_error` with the bare message `Not found` is fixed by sending those platform credentials, rather than a Compliance Access Key or a Console Admin API key in the `x-api-key` header.